**Comparing two snapshots of a Bundle's repository lists**

If you diff two reads of a Claude Tag Bundle's repositories, ordering is predictable: each list comes back sorted by Unicode code point without regard to case. Names are less stable. An entry shows GitHub's name at request time, so renaming a repository or a GitHub organization between reads changes the entry. Each snapshot costs one call, since the write access and read-only lists arrive together and unpaginated. That call is Get Bundle Repositories, from the beta Claude Tag API for Claude Enterprise organizations.